**Q: Cloudflare Containers demo in claude-quickstarts: what actually runs inside each container?**

The entrypoint of every per-session container is `ant beta:worker run`, a command of the `ant` CLI. That process has three jobs. It serves the managed-agent session's tools, which are `bash`, `read`, `write`, `edit`, `glob` and `grep`. It heartbeats the lease on the work item, which is the entry in the self-hosted environment's queue that was claimed for this session. Finally, it exits 60 seconds after the session idles. The demo lives in `managed-agents/self-hosted-sandboxes/cloudflare-containers/` in anthropics/claude-quickstarts, and its `container/Dockerfile` declares `ENTRYPOINT ant beta:worker run`.